**Managing SSO, authentication and feedback settings**

SSO (single sign-on) and authentication management is a security and data control available on both Claude Team and Claude Enterprise plans. It is reserved for Owners and the Primary Owner. Managing feedback settings follows the same rule on both plans. Members with the Admin role or the User role have neither of these permissions.